To have an agent return schema-validated JSON in a TypeScript program, the Claude Agent SDK needs a prompt plus a JSON Schema wrapped in an object whose `type` is `"json_schema"`. The run produces a series of messages, which the program walks through in a `for await` loop:

```typescript
import { query } from "@anthropic-ai/claude-agent-sdk";

// schema is a JSON Schema object defined earlier
for await (const message of query({
  prompt: "Research Anthropic and provide key company information",
  options: {
    outputFormat: {
      type: "json_schema",
      schema: schema
    }
  }
})) {
  // the result message carries structured_output
}
```

The wrapper object goes in the `outputFormat` option of `query()`. A single-shot `query()` throws after an error result, so real code wraps the loop in `try`/`catch`.